**A quiet way to lose citations in Claude responses**

Citations can thin out or disappear from a Claude API response even though they are enabled on the documents and the call completes normally. This differs from adding `output_config.format`, which makes a request with citations fail with a 400 error. One thing worth checking is the wording of both the system prompt and the user prompt. An instruction demanding nothing but JSON might leave the response with few or no citations, so JSON-only prompts should be avoided with this feature.